**Q: I've heard the eight default categories in the product-legal launch review are built around enterprise SaaS, so other industries get extra questions. True?**

True. The launch-review skill in Anthropic's claude-for-legal repository calls its framework enterprise-SaaS-shaped and adds overlays, which are lists of sector-specific regimes, for eight sectors: children/minors, gaming/loot boxes/in-game currency, financial/fintech, health, education, employment/HR tech, government/public sector, and consumer/retail/marketing. If a launch involves one of them, Claude is told to ask the overlay question alongside the base-framework question for each affected category, and to surface the sector regime before calibrating severity. The skill's reason is that a launch that checks all 8 boxes but misses a sector regime still ships with a hole.